**Sending `user.custom_tool_result` with `send_` (Anthropic Ruby SDK, Managed Agents beta)**

`user.custom_tool_result` carries the output of a custom tool, one your application runs itself, into a Claude Managed Agents session. Its `custom_tool_use_id` holds the id of the `agent.custom_tool_use` event being answered, and `content` is an array of blocks.

```ruby
client.beta.sessions.events.send_(
  session.id,
  events: [{
    type: "user.custom_tool_result",
    custom_tool_use_id: "sevt_abc123",
    content: [{type: "text", text: "All 42 tests passed."}]
  }]
)
```

Two limits apply. A call whose `evaluated_permission` was `deny` never receives this event, and a call marked `ask` must be confirmed before the tool runs at all.